**Code review: verifier for Claude Managed Agents workload authorization grants**

The change under review adds a Python verifier for workload authorization grants, the short-lived JWTs (beta, by request) that Anthropic sends to a token endpoint on behalf of an agent in Claude Managed Agents. After signature verification, it runs this logic:

```python
def check(header, claims, now, our_issuer, allowed):
    if our_issuer not in claims["aud"]:
        return False
    if now > claims["exp"]:
        return False
    return claims["nickname"] in allowed
```

**Audience is too loose.** An array with extra entries passes, and on a string `in` matches substrings. `aud` must be exactly our authorization server's issuer URL, given as a string or as the sole array item:

```python
if claims["aud"] not in (our_issuer, [our_issuer]):
    return False
```

**Type is never read.** Require `header["typ"] == "oauth-wag+jwt"`.

**Time is half checked.** The current time has to fall between `nbf` and `exp`. If we add an `iat` (signing time) check, it needs a few seconds of allowance for clock skew.

**Replay is possible.** Record each accepted `jti` and refuse a grant whose `jti` was accepted before.

**`nickname` must not authorize.** Identify the agent by the pair of `iss` and `sub`. Apply the customer's policy, narrowing by `workspace` or `agent_id` where wanted. Removing the caller check would not fix it, since an issuer check alone can admit every agent in the customer's organization.

**Confirm the signature step.** It should use the issuer's key named by `kid` and require the grant's `alg` to equal that key's `alg`, currently `ES256`. It must refuse `none` and every HMAC algorithm.

The issuer, resource and scope checks are also still needed before a token is issued.